**Decision guide: responding to the workflow hardening check**

The workflow `.github/workflows/workflow-hardening.yml` in the anthropics/claude-agent-sdk-python repository checks the protections around GitHub Actions jobs that call Claude. The guidance below follows the repository's CLAUDE.md.

**Does the check see my job?** It examines jobs that run the Claude Code action or mention `ANTHROPIC_FEDERATION_RULE_ID`, and it fails if such a job breaks the firewall-runner protection (`runs-on: ubuntu-24.04-firewall`) or the auto-permission-mode protection (`--permission-mode auto`). A job that calls Claude some other way is invisible to it, so new workflows also need a check by hand.

**Is the failure about the allow list?** The allow list, `.github/egress-firewall.yaml`, names the hosts those jobs may reach besides any that GitHub's firewall allows by default. The check fails when the list is missing, is empty, is not `mode: enforce`, or names a host with `*`. Keep `mode: enforce`, because that setting makes the firewall block unlisted hosts, and follow the file's header when adding one.

**Can the job not meet the runner or permission-mode rule?** Add it, with the reason, to the matching exemption table in `.github/scripts/check_workflow_hardening.py`. If the table is `EXEMPT_FROM_AUTO_MODE`, the job must set no permission mode at all. Skipping or weakening the check is ruled out.

**Does the change touch `test-e2e`?** For that job the check verifies only that the matrix's sole Linux entry is `ubuntu-24.04-firewall`. The macOS and Windows steps go unexamined, so `run-e2e-firewalled-macos.sh` and `run-e2e-firewalled-windows.ps1` in `.github/scripts/` are maintained by hand.